Samir's grading tool needs only short written feedback, so he sized the reply limit to fit a few paragraphs and planned his request volume around those short replies. Now he is moving to Claude Sonnet 5.5, which reasons before it answers, and wonders whether the old numbers still hold.

They leave out extended thinking. On the Claude API, thinking tokens count towards `max_tokens`, towards the context window and towards rate limits. A limit sized for the visible answer alone has to cover the reasoning as well, so `max_tokens` should be generous, and streaming should be used for very large values. Input tokens plus `max_tokens` must also fit in the model's context window. With the Python SDK:

```python
import anthropic

client = anthropic.Anthropic()
messages = [{"role": "user", "content": "Grade this essay: ..."}]
max_tokens = 16000
count = client.messages.count_tokens(model="claude-sonnet-5-5", messages=messages)
print(count.input_tokens + max_tokens)

response = client.messages.create(
    model="claude-sonnet-5-5",
    max_tokens=max_tokens,
    thinking={"type": "adaptive"},
    messages=messages,
)
```